**Ignore rules for a transparency log verifier**

The ignore rules of the Access Transparency transparency log (beta, Compliance API) cover three cases:

- **Checkpoint lines:** any line after the root hash that the verifier does not understand. The signature still covers such lines, so they stay part of the signed bytes.
- **Signature lines:** those naming something other than the verifier's origin, or carrying a key hash it does not hold.
- **Keys:** entries of `log_keys`, from `GET /v1/compliance/transparency_log/keys`, whose `algorithm` the verifier does not support.